**Code review: a SPIFFE federation rule for the Claude API**

A pull request proposes this Workload Identity Federation rule, which lets SPIRE workloads exchange a JWT-SVID (a signed JWT holding their SPIFFE ID) for an Anthropic access token:

```json
{
  "name": "spire-inference-worker",
  "issuer_id": "fdis_...",
  "match": {
    "subject_prefix": "spiffe://prod.example.com/ns/inference/*",
    "audience": "https://api.anthropic.com"
  },
  "target": {
    "type": "service_account",
    "service_account_id": "svac_..."
  },
  "workspace_id": "wrkspc_...",
  "oauth_scope": "workspace:developer",
  "token_lifetime_seconds": 600
}
```

**On `subject_prefix`.** The syntax is valid. This field is matched against the token's `sub`, and it handles SPIFFE ID URIs as opaque text, so a trailing `*` works as a prefix and an exact value works too. The scope is the problem. The rule's name refers to one worker, yet the wildcard covers everything registered under `/ns/inference/`. That breadth is appropriate only when all of those workloads should map to one Anthropic service account. Please narrow it to `spiffe://prod.example.com/ns/inference/sa/worker`. Should a more complex pattern be needed later, express it as a Common Expression Language (CEL) `condition`.

**On `audience`.** This is checked against the token's `aud`. Confirm that spiffe-helper, the sidecar fetching the token, requests `https://api.anthropic.com` as well.

**On `token_lifetime_seconds`.** The description calls 600 "the SVID lifetime", which is incorrect. The number controls how long the Anthropic access token returned by the exchange lasts, and the SDK renews that token automatically before expiry.

**After merge.** Once the rule exists, set the worker's `ANTHROPIC_FEDERATION_RULE_ID` to its `fdrl_...` ID.